**Our GitHub repo has skills checked in. If I mount it in a Claude Managed Agents session, does the agent pick them up? And if a skill is added halfway through, does it show up live?**

Yes to the first question, no to the second. Mounting a repository as a `github_repository` resource in Claude Managed Agents (beta) also loads whatever skills are kept in the `.claude/skills` directory at the repository's root.

Discovery runs a single time per session, against the repository state checked out when the session starts. A skill added afterward isn't discovered by the running session. To use it, create a new session whose checked-out branch or commit contains the skill.